Wording such as "it is locked out" or "keep it locked out" reports a machine's status, and Claude for Manufacturing allows it in the morning report only when a person or a record says the machine is in that state. Otherwise Claude is to give the instruction "lock it out", whether on the report page, in a summary or in a message. Confirmation from a person or record does not remove the lockout lines from the page. This wording rule is set by the `daily-production-report` skill.